**Setting a model ID that closely resembles a known name**

An unrecognized model ID that almost spells a known model name or alias is still sent by the Claude Code session exactly as you wrote it. If you meant that ID, nothing needs renaming, though you should correct the context window when Claude Code's assumption is wrong. If you mistyped, replace it with the suggested name in the place where you configured it. The near match produces one of two warnings: `Model "<model>" isn't recognized · did you mean "<suggestion>"?` or `Claude Code doesn't recognize the model "<model>". Did you mean "<suggestion>"?`